Under the SELECT BRIEF of `/math-proof:siege`, a skill in the math-proof Claude Code plugin, every commit query (a request for the full rigorous proof of one route) must contain the route's actual content. A reference to the route is not enough, because the engine answering the query sees nothing but the query file followed by the problem statement. The judge sub-agent that writes these queries is also told not to copy the problem statement into any of them.